The script in Noor's Claude Code plugin works on her laptop only, because she hardcoded the plugin's folder path in it. She also tells each colleague to edit the script by hand and insert their own setting.

Neither workaround is needed when the script runs as a plugin hook, an action Claude Code runs automatically at a lifecycle event. Every hook process receives `CLAUDE_PLUGIN_ROOT` and `CLAUDE_PLUGIN_DATA` in its environment. It also receives `CLAUDE_PLUGIN_OPTION_<KEY>` for each user configuration value. Those are the `userConfig` values in the plugin manifest that Claude Code prompts the user for.

The script reads them like any other environment variable:

```bash
#!/bin/sh
echo "root: $CLAUDE_PLUGIN_ROOT"
echo "data: $CLAUDE_PLUGIN_DATA"
```

Noor replaces the hardcoded path with `CLAUDE_PLUGIN_ROOT`. She makes the per-person setting a user configuration value and reads it from the matching `CLAUDE_PLUGIN_OPTION_<KEY>` variable.